**Are there agent names I must avoid when a Claude Managed Agents agent has an advisor turned on?**

One: `anthropic.advisor`. In Managed Agents (beta), enabling `advisor` (a model the primary thread consults mid-turn) reserves that name, and every consultation thread carries it. You'll see it as `agent_name` on the thread lifecycle events and as `from_agent_name` on the event that delivers the advice.

While the advisor is enabled, a request that puts an agent literally named `anthropic.advisor` in `subagents.predefined_agents` or `workflows.predefined_agents` is rejected with a 400 validation error. The advisor itself can't be listed in either place. It's configured only through its own setting in the `multiagent` block, such as `"advisor": {"type": "enabled", "model": "claude-opus-5-6"}`. Advisor models aren't available on Amazon Bedrock.